**One parameter, two meanings: `limit` in Claude Platform's usage and cost reports**

Both generations of Admin API reporting accept `limit`, and it counts a different thing in each.

The legacy reports, `GET /v1/organizations/usage_report/messages` and `GET /v1/organizations/cost_report`, count time buckets:

| Bucket size | Default `limit` | Maximum |
| --- | --- | --- |
| `1d` | 7 | 31 |
| `1h` | 24 | 168 |
| `1m` | 60 | 1,440 |

A default daily request therefore returns one week. To get the rest, follow `next_page` for as long as `has_more` is true. Those page fetches may run quickly, but recurring polls of the legacy reports belong at about one per minute.

The beta Usage and Cost Analytics endpoints, `/v1/organizations/analytics/usage` and `/v1/organizations/analytics/cost`, count rows: 20 unless you say otherwise, 1,000 at most. What a row is depends on the request. Leave out `time_bucket_width`, which has no default value, and a row is one combination of `group_by[]` values over the full range. Set it to `1m`, `1h` or `1d` and the data is divided by time, with empty buckets omitted. A legacy `limit=7` copied across would no longer mean seven days.

The cost endpoint adds one more wrinkle. The `description` grouping of the legacy `cost_report` does not exist there. `/cost` can instead split by `cost_type` and `token_type`. These splits are exempt from two counts: they don't use up any of the five `group_by[]` dimensions, and the additional rows they create don't count toward `limit`.